**Choosing the scope of a sandbox setting**

Before adding a Bash sandbox setting in Claude Code, decide whether it should hold for all your projects or for just one, because the location of the setting determines that. For the broad scope, write it in `~/.claude/settings.json`. To confine it to a single project, use `.claude/settings.local.json`, keeping in mind that its entries may be ignored, such as when managed settings set `allowUnsandboxedCommands` to `false` or `allowManagedDomainsOnly` to `true`.